Specifying an agent in a Claude Cowork plugin takes three answers: proactive or on-request triggering, the tools required, and the format of its output. Specifying a skill takes its triggering queries, its knowledge domains and a decision on reference files, with accepted arguments and needed tools such as Read, Write, Bash or Grep added when the skill is an action that the user starts. Claude gathers these answers in Phase 3 (Design & Clarifying Questions) of create-cowork-plugin, a skill published in Anthropic's knowledge-work-plugins repository.